**Post-incident review (illustrative): a transcript export that retried all night**

*What happened.* A nightly job read local session transcripts (sessions run on users' machines) from Claude Platform's Compliance API, newest first with `order=desc`. One very large session returned a 400. The job failed to classify the response, fell into a generic retry loop, and never reached the remaining sessions.

*Cause.* The response carried `transcript_page_read_limit_exceeded` in `error.details.error_code`, which says that a transcript page is too large to read and that a retry will not help. The job had searched the message for a phrase that an engineer mistyped. Matching on `error.type` alone would not have worked either, since `invalid_request_error` is shared with the other 400s, and even a correctly typed phrase could stop matching if the message is reworded.

*First attempted fix.* The on-call engineer reduced `limit`. A smaller `limit` is not a dependable way around this error, and the change was reverted.

*Changes made.*

1. The job now recognizes the error by its error code.
2. After a newest-first failure, it restarts that session oldest first: `page` removed, `order` omitted (`asc` would also do), the request timeout set to 5 minutes or more, and `next_page` followed until `null`.
3. If the oldest-first walk meets the same code, the job does not resend the request. It keeps the pages it has, flags the session as incomplete, and continues with the rest of the export.
4. For each incomplete session, the job logs the `request-id` response header so that the team can pass it to its Anthropic representative.